**A performance review prompt for Claude Cowork**

This prompt has Claude Cowork draft quarterly reviews for each engineer on a team list:

```
I'm writing quarterly reviews for my reports. For each engineer in my team list, draft the review in our framework with evidence linked for every claim, drawing on their work this quarter and their last review's growth areas. Flag where I need to add my own judgment; do not write the rating.
```

It is used with a working folder that holds the framework, template, earlier reviews and roster, and it works without the Human Resources plugin.